The URL option and the authentication type of a Claude connector listing are separate choices, but the URL option restricts which types work.

| Type | Universal URL | Multiple URLs | URL pattern |
| - | - | - | - |
| `oauth_dcr` (Dynamic Client Registration) | Yes | Yes | Yes |
| `oauth_cimd` (Client ID Metadata Document) | Yes | Yes | Yes |
| `oauth_anthropic_creds` (Anthropic-held client credentials) | Yes | Yes | No |
| `custom_connection` (custom URL or OAuth client credentials entered at connection time) | Yes | No | Yes |
| `none` (no authentication) | Yes | Yes | Yes |